**A Python example of verifying Claude Tag tokens**

An engineer building a gateway for Claude Tag's Federated agent access has to verify each incoming identity token and decide which subjects to accept, whether an exact list of agents or any agent in the organization. Anthropic publishes Python code that performs the verification and supports both ways of pinning subjects, together with tests that run offline. The repository is the sample gateway at `https://github.com/anthropics/claude-tag-wif-gateway-sample`.